**Stopping a batch early or running out of time**

Two events can keep a batched Claude request from being sent to the model. The user may cancel the batch while that request is still waiting, or the batch may reach its 24-hour expiration first. You are not charged for the request in either case. The Message Batches API records the first event as a `canceled` result and the second as an `expired` result.